**Writing a runbook for on-call staff. What should it say about Claude Managed Agents tool calls that stop and wait for approval?**

Start by telling readers that pauses are expected. The `auto` permission policy in Managed Agents (beta `managed-agents-2026-04-01`) does not guarantee an uninterrupted run, because under it a tool call can pause for your approval. An agent's toolset sets the policy like this:

```json
"default_config": { "permission_policy": { "type": "auto" } }
```

Then give two rules for answering a paused call. First, when nobody is watching the run, the answer is `deny`. Second, never answer `allow` to every paused call. A handler that approves everything automatically is the wrong design even when it would keep a job moving, so the unattended path in the runbook should end in `deny`.